A slide-deck generator written with the Anthropic TypeScript SDK catches `PaymentRequiredError` to show a billing notice. Occasionally a streamed deck ends halfway, the log records HTTP `200`, and the notice never appears.

The generator charges customers through linked billing (Claude Platform OAuth, beta). When `linked_organization_billing_unavailable` cuts a streamed reply, usually because the customer's credit ran out, the status is already `200` and the error arrives inside the stream:

- **On `/v1/messages`:** an `error` event with `billing_error` in `error.type` and `linked_organization_billing_unavailable` in `error.details.error_code`. The SDK's class for a `402`, `PaymentRequiredError` in TypeScript, doesn't catch it.
- **On `/v1/chat/completions`:** a last `data:` line that holds an OpenAI error object, with `billing_error` in `error.code` and no `[DONE]` after it.

The developer needs a second check, in the stream handling, that looks for these fields.